**Q: Our team likes committed pricing, but we really don't want to be tied up for a year or three. Someone mentioned that Archera has something shorter. What is it?**

They probably meant Guaranteed Commitments, which Archera names as its differentiator in its Claude marketplace listing. Archera is a platform for planning, buying and managing cloud commitments on AWS, Azure and Google Cloud. It defines a Guaranteed Commitment as a standard cloud commitment that Archera stands behind. According to Archera, this gives you committed-rate savings with a term as short as 30 days, in place of a 1- or 3-year lock-in. Archera says it charges a premium on the Guaranteed Commitments you choose to buy, and only while they are saving you money.